When a team finds a habit it has not yet taken up with Claude in a channel, it needs a first step and a place to read more. One suggestion to try and a pointer to the relevant lesson cover both needs. They appear for every row marked "no" on the habit checklist that belongs to the "Introduction to Claude Tag" course on Claude Academy.